**I already use Zod everywhere. Can I define a Claude tool with it, and see its arguments while they're being written?**

Yes to both. The Claude TypeScript SDK's beta helper `betaZodTool` builds a tool for the tool runner (`client.beta.messages.toolRunner`) from a Zod schema and a `run` function. Adding `eager_input_streaming: true` streams the tool input as it is generated.

```typescript
import { betaZodTool } from "@anthropic-ai/sdk/helpers/beta/zod";
import { z } from "zod";

const getWeather = betaZodTool({
  name: "get_weather",
  description: "Get current weather for a location",
  inputSchema: z.object({
    location: z.string().describe("City and state, e.g., San Francisco, CA"),
  }),
  run: async ({ location }) => `72°F and sunny in ${location}`,
  eager_input_streaming: true,
});
```

That option form needs `@anthropic-ai/sdk` 0.136.0 or later. On earlier releases, spread the flag onto the returned tool: `{ ...betaZodTool({...}), eager_input_streaming: true }`.